**From a staffing ratio to a test for models: the reasoning behind GC AI**

In-house legal work at midsize and enterprise companies is shaped by a ratio. One lawyer answers to dozens of internal stakeholders whose deadlines compete, and a question that looks simple may still take hours to research and write up. Anthropic's case study on GC AI, a platform for in-house legal teams, illustrates the scale with one customer at which a solo lawyer using GC AI supports $8 billion in revenue.

Early AI did not solve this problem, according to Cecilia Ziniti, Co-founder and CEO of GC AI. She said that before stronger models, legal AI systems required more manual prompting and editing to reach a useful result. They could assist with drafting and research, but the outputs often needed significant cleanup. "Combine that with the need to verify sources, and early AI models alone didn't save time or yield more excellent results for most lawyers," she said.

That diagnosis set the requirement. Ziniti explained that GC AI needed models able to produce clear, structured outputs that lawyers could review quickly and integrate into their work. She described the approach as built on trust in the process and the sources, on minimizing hallucination, and on enabling the lawyers and legal teams in the loop to verify and work at their own speed.

GC AI's way of testing models matches that requirement. The company continuously evaluates leading models on real legal tasks in four areas: research questions, contract analysis, legal drafting, and structured explanations. Its key measure is whether a lawyer can take the output and turn it into a final answer quickly.